"I took that setting out of the file, so why is it still on the agent?" asks a developer on a train-delay notification service after reapplying the configuration. A teammate worries about the opposite, that every setting missing from the file will be wiped.

Both questions are answered by how `ant apply`, the `ant` CLI command that updates Claude API resources from files, treats absent fields. A field deleted from the file is cleared on the resource only if the API allows that field to be cleared. One that the API can't clear keeps its current value, which explains the first developer's surprise. A field the file never set also keeps its current value, which settles the teammate's concern.

To see what a run will do, they print the detailed plan, a field-by-field diff for each update, without changing anything:

```bash
ant apply --dry-run
```